A tech lead keeps a text file of background, including goals, past decisions, and which repositories matter, and pastes it at the top of every new coding session. He is tired of the ritual.

Claude Code Projects, in public beta on Pro, Max, Ultra, Team, and Enterprise plans, carries context across threads, the parallel sessions Claude starts for each task. Three things do it, and he sets each once:

- **Project memory**: notes Claude keeps on requirements, decisions, and pitfalls. He asks Claude to remember something. Memory must be on in claude.ai.
- **Project instructions**: text sent to each new thread, set in **Project settings > General > Project instructions**.
- **Repositories, files, and environment**: what cloud threads clone, read, and run in, set in **Project settings > Environment** and the **Context** tab.

A thread running on his own computer through Remote Control gets the instructions but not the memory files.